`forceRemoteSettingsRefresh`, when set in an endpoint-managed source (MDM or a managed settings file on the device), makes Claude Code exit if the server-managed settings fetch fails on a first launch with nothing cached. Without it, a session that does start runs with no server-managed settings, while endpoint-managed settings continue to apply. In that case Claude Code warns, in interactive sessions and in Claude Desktop's Code tab, that no remote policy applies.